`mock_tool_execution(tool_name, tool_input)` stands in for real tool calls in the Claude Cookbook recipe "Tool search with embeddings" (Python, November 24, 2025). It checks the tool name in an `if`/`elif` chain and returns made-up data as a JSON string. The function exists for demonstration only; a real application would call actual APIs or services. One of its branches:

```python
elif tool_name == "get_timezone":
    location = tool_input.get("location", "Unknown")
    return json.dumps(
        {
            "location": location,
            "timezone": "UTC+9",
            "current_time": datetime.now().strftime("%Y-%m-%d %H:%M:%S"),
            "utc_offset": "+09:00",
        }
    )
```